Product managers looking through the Claude marketplace on claude.com for a plugin built around their role will find one whose listing says it covers the whole product management (PM) job. It delivers that coverage, according to the listing, through a set of PM skills, commands and agents. The plugin's name is Leeward Product Management Toolkit.